"Which hostnames does this actually open?" asks the lead of a robotics-simulation team, before approving registry access for a build agent.

The setting is `allow_package_managers` in a Claude Managed Agents (beta) cloud environment with `limited` networking. Set to `true`, it opens hosts that include:

- Python: `pypi.org`, `files.pythonhosted.org`
- Node.js: `registry.npmjs.org`, `registry.yarnpkg.com`, `nodejs.org`
- Rust: `crates.io`
- Ruby: `rubygems.org`
- PHP: `packagist.org`
- Java: `repo1.maven.org`
- Ubuntu (apt): `archive.ubuntu.com`
- Code hosting: `github.com`, `gitlab.com`, `bitbucket.org`
- Containers: `registry-1.docker.io`, `ghcr.io`

These are a selection from a longer list that Anthropic maintains and can change. They add to whatever `allowed_hosts` names. Access is granted per host, so the sandbox can upload to these hosts as well as download, for example with `git push` or a package publish. If the build agent reads untrusted input, a successful prompt injection could copy files out that way.